Kwame typed his identity provider's address from memory when registering it with Anthropic, adding a trailing slash. Decoding one of the provider's tokens, he sees the address there has no slash, and he wonders if that matters.

It does. The Claude API's beta Create Federation Issuer endpoint (`POST /v1/organizations/federation_issuers`) returns a `BetaFederationIssuer` object, the record of an external identity provider that the organization trusts for the RFC 7523 jwt-bearer grant. Its `issuer_url` must match the incoming JWT's `iss` claim exactly, so the value should be copied from a real token.

The response shows what was stored. It has `type: "federation_issuer"` and a tagged `id`, as in this excerpt:

```json
{
  "id": "fdis_01SDCCSbTxrXDpWc1phhtcfK",
  "type": "federation_issuer",
  "issuer_url": "https://token.actions.githubusercontent.com",
  "name": "github-actions"
}
```

Comparing the returned `issuer_url` with the token's `iss`, character by character, reveals a mismatch like his.